A JSON value written inside `json!` in Anthropic's Rust SDK stays on one line when it fits and otherwise gets one key or item per line:

```rust
json!({ "a": 1 })
```

Several imports from the same crate are merged into one `use` statement, matching the rustfmt setting `imports_granularity = "Crate"`. When a module has a folder, its file is `foo/mod.rs` and not a `foo.rs` next to `foo/`. The `#[path]` attribute is forbidden, and silencing a warning with `allow(dead_code)` requires a reason stating when it can be removed. These are the layout and formatting rules in the `CLAUDE.md` of anthropic-sdk-rust.